**Q: Once results are merged, grouped and sorted, how does the enterprise-search plugin have Claude finish the job? I'm especially curious how it decides how sure to sound.**

The last three steps of the knowledge-synthesis skill's six-step workflow cover this. Step 4, Assess confidence, is written as "freshness × authority × agreement". Freshness is how recent a result is, authority reflects the kind of place it came from (an official wiki ranks above a mid-thread chat message), and agreement is whether the sources concur. Step 5, Synthesize, produces a narrative answer with attribution. Step 6, Format, chooses the detail level appropriate to the result count, for which the skill has small (1-5), medium (5-15) and large (15+) tiers. The skill is in Anthropic's knowledge-work-plugins repository.